"Employees get twelve days per year," reads one snippet in an HR policy bot's index, with no hint of which country's handbook or which kind of leave it describes. To compensate, the developer wrote a script that pastes the handbook title and section heading onto every snippet before vectorizing it.

Contextualized chunk embeddings remove the need for that script. Voyage AI by MongoDB, an embeddings provider available to Claude developers since Anthropic has no embedding model, offers `voyage-context-4` and its previous generation, `voyage-context-3`. Both produce chunk-level vectors that capture full document context without manual metadata augmentation. `voyage-context-4` is optimized for general-purpose and multilingual retrieval quality.

In the `voyageai` Python package these models are called with `contextualized_embed()` instead of `embed()`. Dimensions are 1024 by default, or 256, 512, or 2048. The 120,000-token context length applies when `enable_auto_chunking` is `true`; otherwise all inputs together can't exceed 32,000 tokens.